**I have no `active_config` file, so the PHP SDK won't load any profile, correct?**

That held for earlier versions, but not for v1 of the Anthropic PHP SDK. When you pass no credential, and none of `ANTHROPIC_API_KEY`, `ANTHROPIC_AUTH_TOKEN`, `ANTHROPIC_PROFILE`, or the workload identity federation variables is set, v1 uses the active profile on disk. The active profile is whichever one the `active_config` file names, and otherwise the profile called `default`.

A related assumption also expired. Earlier versions skipped an `ANTHROPIC_PROFILE` that named a missing or invalid profile. In v1, when the lookup reaches such a value, `new Client()` throws `Anthropic\Core\Exceptions\AnthropicException`. Fix the name or unset the variable.